**How to set up the Agent SDK scheduled repository reviewer**

These steps prepare a Python environment for the Claude Cookbook recipe that builds a scheduled, read-only repository review agent with the Claude Agent SDK.

1. Confirm the prerequisites. You need Python 3.11 or later, an Anthropic API key, and `claude-agent-sdk` 0.2.140 or later. The version floor exists because release 0.2.140 added the typed `ResultError`, the exception that the reviewer catches on its failure path.

2. Install the SDK together with `python-dotenv`. Keep the quotes around the version specifier.

```
pip install -U "claude-agent-sdk>=0.2.140" python-dotenv
```

3. Store the key in a `.env` file.

```
ANTHROPIC_API_KEY=your_key_here
```

4. Load the environment variables at the top of your code.

```python
from dotenv import load_dotenv
_ = load_dotenv()
```

5. Run the notebook from its own directory, so that the files it writes land beside it. One of the things it writes is `demo_repo/`, a small sample service with two planted bugs that let you check what the reviewer reports. Those files are never imported, so the bugs stay inert.

Expect a small charge. A full pass through the notebook's live runs typically costs about a dime in API usage, and runs of the companion script cost a similar amount. You do not have to estimate afterwards, because every run prints its own cost in its summary line.